**Q: Claude Code tells me the conversation is "already open in another running Claude session", but I've closed all my other terminals. Is it stuck?**

A terminal isn't what holds it. The agent view message reads:

```text
This conversation is already open in another running Claude session — use that one, or close it and try again
```

It means another background session has the conversation. Background sessions run without an interactive terminal of their own, so having no other terminals open doesn't rule one out. Claude Code won't start a second process that writes to the same transcript. Use the background session that holds the conversation, or stop it and then try opening the row again.